**Code review: returning `AskUserQuestion` answers (Claude Agent SDK, TypeScript)**

Claude called `AskUserQuestion`, the Agent SDK tool for clarifying questions, with two questions. "How should I format the output?" has the header "Format" and `multiSelect: false`. "Which sections should I include?" has the header "Sections" and `multiSelect: true`. The `canUseTool` callback under review returns this incorrect result:

```typescript
// Incorrect
return {
  behavior: "allow",
  updatedInput: {
    answers: { Format: "Brief overview", Sections: "Introduction" }
  }
};
```

**Keys.** The `answers` object is keyed by each question's `question` text. This code uses the `header` values instead.

**Values.** "Brief overview" is an option's `description`. The value must be the selected option's `label`, which is "Summary" here.

**Lost selection.** A question with `multiSelect` set to `true` lets the user pick several options. The user picked Introduction and Conclusion, and only the first survived. A multi-select value can be an array of labels, such as `["Introduction", "Conclusion"]`, or the labels joined with `", "`.

**Missing questions.** The allow result has to carry the original `questions` array next to the answers, because tool processing requires it.

The corrected return value:

```typescript
return {
  behavior: "allow",
  updatedInput: {
    questions: input.questions,
    answers: {
      "How should I format the output?": "Summary",
      "Which sections should I include?": "Introduction, Conclusion"
    }
  }
};
```

The one part that the original got right is `behavior: "allow"`, since answers travel back to Claude as the updated input of an allow result.